One role per listed ARN, named exactly as the ARN names it, is the rule for teams that create Anthropic's IAM roles themselves for Enterprise Frontier Safeguards (beta) customer-owned storage on Amazon S3. Teams that deployed the CloudFormation stack or ran the Terraform apply for the bucket and its key already have every role and can move on. Everyone else finds the ARN list in the Claude Console's **Connect storage** dialog, at the **Create in AWS** step, under **Your own tooling**.